**Questions and answers: scripting Claude Tag Bundle attachments**

These answers apply to the Claude Tag API, which is in beta and available only to Claude Enterprise organizations.

**What does an attachment look like in the API?**
It is a Bundle target, `beta_claude_tag_bundle_target`, on `beta/organization/claude_tag/bundles/targets`. One target records one Bundle attached to a single Slack channel or Slack workspace.

**Can a script rerun the same attach request?**
Yes. A Bundle attaches to a channel or workspace at most once, and sending the request again returns `200` along with the existing target. No duplicate is created.

**Does the same hold for detach?**
No. Repeating a detach returns `404`, so a cleanup script that may run twice needs to anticipate that status.

**Is the target ID enough to read a target later?**
It isn't. The target doesn't store its Bundle's ID, and requests for it need both values. In Python:

```python
client = anthropic.Anthropic()

target = client.beta.organization.claude_tag.bundles.targets.retrieve(
    "btgt_011CZkZpBv9yQd6wKhAr8MnU1CZkZwPd5fSj8tMxUr3ZcH",
    bundle_id="capp_011CZkZjLP1cWxj5EtMmdgbq",
)
```

**Should the script back up Slack channel settings before it attaches a Bundle?**
The attach request gives no reason to. Attach and detach both leave the channel's or workspace's settings as they are.

**Which attachments should the script skip?**
Exclude the on-call Bundle, and exclude any channel or workspace managed by an on-call setup. For those, an attach request and a detach request each return `400`.